**Three pull request operations: how many tools?**

Creating, reviewing and merging a pull request are closely related, and the recommended count in a Claude API `tools` list is one. Defining `create_pr`, `review_pr` and `merge_pr` individually gives a supported model like `claude-sonnet-5-5` a tool for every action to choose among. A smaller set of more capable tools lowers that ambiguity and is simpler for Claude to navigate. The way to get there is consolidation: a single tool with an `action` parameter that selects the operation.